**Allowing Anthropic's seven accounts isn't the whole list**

An administrator who has allowed all seven Anthropic accounts under Google Cloud's domain-restricted sharing still has one entry to add before applying the setup file for Enterprise Frontier Safeguards (EFS, beta) customer-owned storage. The remaining account is the one that uses the key encrypting the bucket, and it belongs to your own project. Put your project's number in place of the digits in `service-123456789012@gs-project-accounts.iam.gserviceaccount.com` to get its address. That account is the Cloud Storage service agent.